Of the parameters in a Model Context Protocol (MCP) 2026-07-28 tool invocation, only the tool's `name` and its `arguments` are declared specifically for calling tools. The remaining three, `_meta`, `inputResponses` and `requestState`, come by inheritance from the base type `InputResponseRequestParams`. Adding the two tool-specific fields to those three inherited ones produces `CallToolRequestParams`, the `params` type of the `tools/call` method.